# Worked example: Claude Code Remote Control after a plan change

Priya has just changed to a Max plan and wants to use Remote Control, the Claude Code feature for continuing a local session from the Claude mobile app or claude.ai/code. Max is one of the eligible plans, along with Pro, Ultra, Team, and Enterprise. Claude Code nevertheless tells her "Remote Control isn't enabled for this account".

**Reading the message.** Claude Code checked whether Remote Control is available for the account she is signed in with, and the result was off. Most often this happens because cached entitlements are outdated following a plan change, which matches her situation.

**Finding the failed check.** To learn which individual eligibility check didn't pass, she runs:

```bash
claude doctor
```

**Refreshing entitlements.** The fix for this message is a logout followed by a login:

```bash
claude auth logout
claude auth login
```

**A second machine.** Her older laptop shows different text: "Remote Control is not yet enabled for your account". That was the wording of the same message before Claude Code v2.1.239. She repeats the logout and login there and updates Claude Code, since an update is part of the fix on old versions.

**A related message.** Her colleague sees "Unable to determine your organization for Remote Control eligibility". This error also involves cached data, but here it is the account information that is stale or incomplete. His fix is a single command, `claude auth login`, which refreshes it.